Before writing any code, a team lead has to decide how a new Windows desktop client for online music lessons will show participants. One developer writes native C++, and two prefer C#. She needs to know what each choice implies for the Zoom Video SDK.

The Zoom plugin's `video-sdk/windows` skill describes three options in `examples/dotnet-winforms/README.md`. A Win32 native C++ app uses the SDK directly with the Canvas API, where the SDK renders to the app's window handle (HWND). The skill credits this route with the best performance.

A WinForms (.NET) app reaches the SDK through a C++/CLI wrapper and uses Raw Data, so the app receives YUV frames and converts them to a Bitmap. A WPF (.NET) app uses the same kind of C++/CLI wrapper and displays video through BitmapSource. Choosing C# therefore means building a wrapper, whichever .NET framework the team picks.